A clinical operations lead notices a remark in a forecast step's output saying that a trial's usual address failed, and he wonders how the record was still obtained.

In runs with an outside registry route, Anthropic's Clinical Trial Forecast skill gets a record in one of two ways. One is the connector's get-trial-details tool for the NCT id. The other is web_fetch of the record_url in the batch file, which is the registry's API v2 record limited to the fields the record shape needs. Runs without such a route use the attached records.

If record_url returns an error, the sub-agent doing the step is told to fetch the whole record instead:

```
https://clinicaltrials.gov/api/v2/studies/<NCT>?format=json
```

It then says so in the step's problem field, which is the remark he saw.